A QA engineer deciding whether to give the Claude Code desktop app another try cares less about new panels than about whether it feels solid and whether she can start reading an answer before it is complete. For the redesign released on April 14, 2026, Anthropic says it rebuilt the app under the hood for reliability and speed.

The app also now streams responses as Claude generates them. In practice, text appears while Claude is producing it, so she can begin reading an explanation of a failing test as it arrives. Anthropic presented these internal changes alongside the visible parts of the redesign, such as the session sidebar and the drag-and-drop layout.